Three output tokens at the start, 510 at the end: those were the counts in Anthropic's example of Claude Opus 5.6 streaming a web search answer over the Claude Messages API. Input moved as well, from 2679 to 10682, while `cache_creation_input_tokens` and `cache_read_input_tokens` read 0 both times. A token dashboard therefore has two sets of numbers to distinguish. The early `input_tokens` and `output_tokens` belong to the `message_start` event, and the later ones belong to `message_delta`.